# Self-test: true or false on Claude API cost and accuracy

**1. A 60-frame animated GIF lets Claude follow the whole animation.**
False. The Claude API takes the first frame only. When Anthropic swapped a GIF for a PNG of that frame, the input token count was identical.

**2. "Verify twice" was a costly instruction on Claude Opus 5.**
True. In Anthropic's support-desk prompt audit (removing patterns left from older models' prompts), cutting it reduced cost per ticket by a third, and "be maximally thorough" was close behind. The retired thinking setting, contradictory rules, and hand-rolled scratchpad each gave back 7 to 11 accuracy points when removed.

**3. The audit made Claude Sonnet 5 more accurate.**
False. Coming from Claude Sonnet 4.6, it saved 14% per ticket with accuracy differences inside noise. Claude Opus 5 saved 14% too and rose from 92% to 97% (95% confidence interval: 3 to 8 points).

**4. Claude Sonnet 5 answered most aggregate questions over a 1,862-row CSV placed in context.**
False. It averaged 26.7% of 25 questions with thinking disabled, a 4,000-token output cap, and no caching; at the default thinking setting the run could not complete. The alternative is a Files API upload with the `code_execution_20260120` tool.

**5. Every pause costs the same under the 5-minute prompt cache.**
False. The cost follows the size of the cached prefix. With 5% of turns paused on small prefixes, the 5-minute and 1-hour durations tied on Claude Sonnet 5; on Claude Opus 5.5 they nearly tied.

**6. Refreshing the 5-minute cache with `max_tokens: 1` requests always beats the 1-hour duration on Claude Sonnet 5.**
False. It saved 7.7% at 5% of turns paused, broke about even at 10%, and lost when every turn followed 6 minutes or more.